**Q: I'm on the Pro plan and want Sonnet 4.6 specifically, with the million-token window, for a big repository. How do I start Claude Code that way?**

Pass the full model name with the `[1m]` suffix when you launch Claude Code:

```bash
claude --model 'claude-sonnet-4-6[1m]'
```

This is the way to start a Sonnet 4.6 session with the 1 million token context window on Pro, Max, and Ultra plans. Sonnet 4.6 reaches 1M only through this `[1m]` variant.

Check your billing before you begin. Sonnet 4.6 with 1M context isn't included with Pro, Max, or Ultra. It requires usage credits on every subscription plan, and the tokens are billed to those credits.